An elevator-repair diagnostic assistant on Claude Opus 5.6 follows a flowchart that a senior technician dictated: check this, then that, then the other. It handles textbook faults but seems boxed in on odd ones.

Two prompting techniques help Claude Opus 5.6 and other current Claude models reason better. The first is to swap the prescriptive steps for a general instruction such as "think thoroughly," which often yields better reasoning than a hand-written plan. Claude's reasoning frequently goes beyond what a person would prescribe.

The second keeps the technician's expertise in a different form: multishot worked examples, meaning several solved cases placed in the prompt. Each one presents a problem, the method to apply, and the expected answer, such as a door that reopens, how to narrow the cause, and the correct diagnosis. These examples shape how Claude approaches similar faults in its own thinking blocks.